Contractors planning kitchen renovations keep one agent session per project. After the app's operator rolled the server back to an earlier release, some of those projects stopped responding properly, and the contractors want to know if their conversations are lost.

Self-hosted Claude Managed Agents 0.16.x and earlier can't always continue a session that a newer release served. After a rollback to one of these releases, the immediate fix for a failing session is to start a new one.

The error decides what becomes of the earlier session:

- A session that fails with `model_request_failed_error` on every turn can continue after the next upgrade.
- A session that fails with `unknown_error` has ended and can't continue.

The operator can sort the affected projects by error and tell each contractor which case applies.